**For planning purposes: we made our own CA for a Claude Enterprise MCP tunnel. Can we run it until the expiry date and swap it that week?**

That would be too late. The certificate authority (CA) created for the "Your own CA" option is valid for 5 years, which the OpenSSL creation command sets with `-days 1825`. You replace it while more than 90 days of validity remain. Count back 90 days from the expiry date of `ca.crt` and schedule the replacement ahead of that point. This timing applies to the tunnel-only CA that you generate yourself and give to the stack's setup component, on Kubernetes through the `tunnel-ca` Secret.